An internal-tools developer is planning a question-answering bot for a game studio. The first version belongs in a web page, but the producers work in Slack and the community team works in Discord. He fears writing the bot three times.

The Chat SDK quickstart for Claude Managed Agents (beta) avoids that rewrite. The app is a research analyst in a browser chat built with Vercel's Chat SDK, where each conversation is one persistent session, a running agent instance on the server side. Swapping the Chat SDK adapter moves the same handler from the browser chat to Slack, Teams, Discord, or WhatsApp.

He can start from `managed-agents/chat-sdk` in the `anthropics/claude-quickstarts` GitHub repository, get the browser version working, and then change the adapter to reach Slack or Discord while keeping the handler he already has.